Dev, a scheduler at an outpatient surgery center, tries to use Cowork on his managed work laptop and sees "Update required". His colleague at the next desk has no trouble, so he suspects his account and asks IT to reset his password.

A password reset won't help, because the message is about the app on the computer. His organization is on Claude Enterprise with the HIPAA configuration, the setting for organizations that handle protected health information and have a Business Associate Agreement with Anthropic. That configuration requires a minimum version of Claude Desktop, and "Update required" means the computer runs a version older than that minimum.

The administrator who manages Dev's laptop resolves the ticket by updating Claude Desktop on it. Any other managed computer showing the same message needs the same update.